**Life Sciences Verification Program: supported platforms**

The Life Sciences Verification Program is a Claude access program that is in beta and isn't yet available on third-party platforms. Access granted under it stays on Enterprise plans, Team plans, and the API. It illustrates a general rule for admins planning a move from Claude Enterprise to Claude Desktop on a cloud provider: each access program lists the platforms it supports.